On the Claude API, interleaved thinking names the pattern in which Claude reasons afresh once each tool result comes back. It takes place inside one assistant turn, and such a turn is not limited to one request. Anthropic's inventory agent, which runs `claude-opus-5-6` with adaptive thinking, illustrates this with the question of whether product MUG-7 sells out before a reorder lands. Its sample run takes three requests to answer, and all three belong to the same turn.